**Q: My understanding is that QuickDesign's skill handles image approval differently depending on whether I'm at the keyboard or the agent is running by itself. Have I got that right?**

Yes. The QuickDesign skill's confirmation rules, in anthropics/claude-plugins-community, separate the two cases for a banana edit, meaning a Nano Banana image edit that will be passed to the Seedance video model.

If the edit looks good and you are paying attention in an active session, one short turn for approval is fine. If the session is autonomous or wakeup-driven, the skill tells Claude to leave the Seedance launch for the next turn, after an explicit signal from you. In both cases the video render waits on your response to the image.